**Worked example: one vulnerability report from intake to deployment**

Consider a hypothetical team that receives a report about a library it uses and follows Anthropic's "Preparing your security program for AI-accelerated offense," which tells organizations to plan for an order-of-magnitude increase in finding volume.

The report first enters triage, which Anthropic calls a bottleneck because it requires expert review and classification. The team gives the finding to a frontier model, which can deduplicate it against the existing backlog, use its knowledge of the team's assets to estimate exposure, and draft a remediation ticket with the affected code paths already identified.

Next comes the question of whether the vulnerable code is reachable. For this, Anthropic suggests looking into open source software and third-party services that evaluate reachability.

Suppose the report is clear and thorough and includes a proof-of-concept. Under what Anthropic calls "AI upgrade automation," the model can then directly test a patch to confirm that the exploit path is closed. Anthropic notes that frontier models are increasingly capable of generating such patches to accompany vulnerability reports. When the library's maintainers issue a fix, the model can automate accepting that upstream patch, validating that the upgrade doesn't break tests or internal systems.

Delivery runs through a process the team built earlier on Anthropic's advice: automation that continuously delivers new software updates to IT and production infrastructure. Regression testing on each update gives the team confidence that it can deploy quickly.

Had the affected software come from a vendor, the team's preparation would include its third-party risk management process. Anthropic says vendors should face the same expectations, and that suppliers should be asked whether they scan their own code and how they are preparing for accelerated exploit timelines.